Consider two agent sessions on a self-hosted Claude Managed Agents server that uses risk detection, the feature that reviews sessions. One began after yesterday's check. The other existed before that check and has changed since. Both are up for review in the next run, the former for being new and the latter for being changed. The run that collects such sessions is the daily check, which follows the initial 28-day check and measures from the last check.